The `model` field of `ClaudeAgentOptions` is what gives a Python Agent SDK session a 1M-token context window. It can name a model that has that window by default, such as `claude-opus-5-5`, whose sessions compact near 400K tokens by default. It can also name the `[1m]` variant of a model that has one, such as `claude-opus-4-6[1m]`.

```python
from claude_agent_sdk import ClaudeAgentOptions

options = ClaudeAgentOptions(model="claude-opus-5-5")
```